**Which version removed the schema-match guarantee**

An app that calls Claude Opus 5.6 or Claude Sonnet 5.6 through the API cannot count on every response conforming to the schema it supplies, because the API has stopped guaranteeing that match for these two models. Anthropic's changelog of Dec 21, 2026 labels this "a breaking change". The version responsible, and the one both models use, is called Structured Outputs v2.